**Credentials for List Plugin Marketplaces**

List Plugin Marketplaces (`GET /v1/organizations/plugin_marketplaces`), a Claude API endpoint for Claude Enterprise organizations, accepts two types of key. The first is an Admin API key carrying either the `read:plugins` scope or the `read:org_audit` scope. The second is a Compliance Access Key carrying the `read:compliance_org_data` scope. That last scope has a condition: the endpoint honors it only while the Compliance API is enabled.